A newly hired office coordinator at a printing firm has just linked the company's NetSuite account to Claude. She has no particular task in mind yet and types, "I just connected. What can I do?"

Questions of that kind are the purpose of `netsuite-suiteskills-onboarding`, a skill included in the NetSuite SuiteSkills plugin in the Claude marketplace. It is used for orientation, either to SuiteSkills itself or to a connected NetSuite.

The plugin's listing spells out when the skill applies: when the user asks to get started, asks "what can I do," says they just connected, asks which skills are available, or asks where to start. Her message matches two of those cases. The plugin's other four skills cover specific areas, namely Customers & Sales, Finance and Accounting, Inventory and Operations, and Workforce.